# Worked example: testing a second install of an existing tunnel

Priya's organization has a Claude Enterprise MCP tunnel, which lets Claude reach the company's MCP servers through custom connectors in claude.ai. One install of the tunnel stack is already running. Priya has just deployed another install of the same tunnel with Docker Compose on a new Linux host, and the `docs` server already has its connector at `https://docs.abc123.tunnel.anthropic.com/mcp`.

She asks Tom, a member of the organization, to run the test. Tom locates the connector in his claude.ai connector settings, signs in by clicking **Connect**, and asks Claude to use one of its tools.

Priya then reads the `request completed` lines from `mcp-proxy`, the stack's proxy, on the new host. She sees one line for the connector with status `401`, logged before Tom finished signing in. She sets it aside, since a `401` ahead of sign-in is expected. The log of the first install shows a `200` at the time of Tom's tool call, and the new install shows nothing for that call.

The `200` tells her that the tunnel works, but her task is narrower. For another install of an existing tunnel, the test must be repeated until the `mcp-proxy` log of that particular install records `request completed` with status `200` or `202`. A success on the first install doesn't meet that condition.

Tom asks Claude to call the tool again, and Priya rereads the new host's log after each attempt. On a later attempt, the new install logs `request completed` with status `202` at the moment of the call, and she marks that install as verified.